**Scraping social, Google and other platforms with the Apify plugin**

Data from Reddit, Yelp, Airbnb, LinkedIn, X/Twitter, YouTube, TikTok, Facebook and Instagram, along with Google Maps, Google Search and Google Trends, falls to one skill in the Apify plugin from the Claude marketplace. Its listing presents the skill as universal, AI-powered and suited to any platform, with these twelve among the named examples. The skill is called `apify-ultimate-scraper`.